**SEP-1686 (Tasks) in the Model Context Protocol**

SEP-1686 is a Standards Track proposal for the Model Context Protocol (MCP), created on 2025-10-20. It introduced the task primitive and the task ID, which let a client send a request such as a tool call now and fetch its result later. The proposal is kept as a historical record of the experimental tasks feature that shipped in the `2025-11-25` specification. In the draft specification, tasks leave the core protocol and move to the `io.modelcontextprotocol/tasks` extension (SEP-2663). For authoritative requirements, the current MCP specification applies, not SEP-1686.